Anthropic's `k12-lesson-differentiation` skill permits one quantity adjustment among its acceptable below-level English language arts scaffolds: reducing the number of text evidence examples a student must find. Its example is finding 1 example instead of 3. The allowance has a condition, which is that the task type must be preserved. Switching below-level students to a different type of task is not allowed under this scaffold.